A new Claude model has just been released, and the engineer behind a warehouse-robot scripting assistant wonders whether anything needs doing. The assistant uses the advisor tool (beta): a smaller executor model writes the scripts and consults a frontier model when stuck. The pairing tested well when it was built.

That earlier result should be rechecked at every model release. A release moves two things that justified the design. One is the capability gap, since an advisor can only pass along capability that the executor lacks. The other is the price ratio between the two models.

The engineer reruns the evaluation on the assistant's own tasks, records score, spend and consult rate, and compares the pairing with the same model at lower effort and with the next model down running alone. The pairing stays only if it still beats the single model's whole curve.